**Questions to ask before adding a second Claude model for planning**

Does the app answer one question and stop? Then there is nothing to plan. Is it purely a pass-through picker where users select a model and so set their own balance of cost and quality? Does each turn truly call for the stronger model's full capability? A yes to any of these marks a workload that is less suited to having a cheaper executor model consult a more intelligent advisor model. That pairing is Claude Platform's advisor tool, which is in beta.